**Q: Admin says he accepted consent for the Claude Office add-in. How do I confirm it from the CLI?**

Look up the add-in's service principal in the tenant with this `az` command, which the claude-for-msft-365-install plugin's consent command gives as its verification step:

```bash
az ad sp show --id c2995f31-11e7-4882-b7a7-ef9def0a0266 --query appId -o tsv
```

There are two outcomes to read. If the output is the same GUID, `c2995f31-11e7-4882-b7a7-ef9def0a0266`, the service principal exists in the tenant and the Azure admin consent worked. If the command instead errors with "does not exist", the consent didn't complete, even if the Global Admin believes that it did.